A helpdesk lead wants a small bot that answers colleagues inside Zoom's Team Chat and does nothing else. His developer asks which login method to set up. For chatbot-only apps in Team Chat, the `zoom-oauth` skill in the Zoom plugin for Claude (anthropics/knowledge-work-plugins) recommends Client Authorization.

Two settings define it. The app type is General, and the grant type, meaning the way the app obtains its token, is:

```
client_credentials
```

The skill gives the industry name as Client Credentials Grant, with the qualifier "chatbot-scoped". That qualifier helps avoid a mix-up, because Account Authorization also carries the industry name Client Credentials Grant yet uses a Server-to-Server app and `account_credentials`. Since the helpdesk project is a chatbot only, the developer picks a General app with `client_credentials`.